**Q: Does Anthropic look over our configuration before a Claude Tag federated connection goes live? I'd assumed there was a review.**

There isn't one. Anthropic doesn't review the gateway, trust policy, or authorization server that you use with Federated agent access. When you connect a gateway, the console offers a connection check, which confirms that the gateway rejects a token whose subject isn't your organization. AWS role, Google Cloud identity, and authorization server connections have no connection check. AWS roles do have a separate tool, **Check trust policy**, which checks a trust policy you paste against the connection's token format. Everything else you verify yourself, using the steps on each connection type's setup page.